Streamed thinking on the Claude API comes in bursts. When a request sets `display` to `"summarized"` in the `thinking` field on a supporting model such as Claude Opus 5.6, the summary of Claude's reasoning can arrive in large chunks, with pauses between them. A program that prints `thinking_delta` events as it receives them shows that uneven pace on screen.